**True or false: five claims about Claude Platform on AWS**

Claude Platform on AWS gives access to Claude with AWS IAM and AWS Marketplace billing, and Anthropic operates it. Judge each claim before reading the answer.

**1. "A feature that Amazon Bedrock lacks is missing here too."** False. Bedrock is partner-operated and offers a feature subset, but its availability limits do not transfer. Treat this platform as first-party, allowing for separately tracked per-feature exceptions. Managed Agents differs in three ways: sessions run autonomously for at most 6 hours before reauthentication, sessions on self-hosted environments cannot attach memory stores, and self-hosted workers follow their own authentication rules.

**2. "The model string needs `anthropic.` in front."** False. Send the bare ID, such as `claude-opus-5-6`.

**3. "A short-term API key requested for 10 hours always works for 10 hours."** False. Its lifetime is the lesser of the requested duration, the underlying credential's expiry and 12 hours. If that credential expires in 3 hours, the key lasts 3 hours.

**4. "A 403 proves that the request left my machine."** True. A 403 means the server was reached, so look for a wrong `workspace_id` or an IAM action that the principal lacks. When the region or `workspace_id` is absent altogether, an SDK client throws during construction and sends nothing. The `ant` CLI is an exception: it does not throw on a missing workspace ID, so confirm with `ant auth status`.

**5. "A self-hosted Managed Agents worker can use a Console-generated environment key."** False on this platform, because such keys don't work against the AWS endpoint. The worker authenticates with IAM/SigV4 or an AWS-Console API key plus the `AnthropicSelfHostedEnvironmentAccess` managed policy.